A test-protection reminder is a line in the prompt that tells Claude how important its tests are during a long-running agent task spread over several context windows. It accompanies the practice of having Claude write tests up front and track them in a structured file such as `tests.json`. Anthropic suggests this wording:

```text
It is unacceptable to remove or edit tests because this could lead to missing or buggy functionality.
```